Every night a script of Hannah's runs Claude Code unattended to research competitor announcements. Partway through the long run, Claude stops being able to search the web and never regains the ability, although her daytime terminal sessions recover after a while.

The difference is how the WebSearch limit refills. WebSearch is Claude Code's web search tool, and a session has a limit on its calls. In an interactive terminal session that limit refills at `100` calls per hour by default. In a non-interactive session the default is `0`, which turns refill off.

With Claude Code v2.1.290 or later, Hannah can set the rate in calls per hour through `CLAUDE_CODE_WEB_SEARCH_REFILLS_PER_HOUR`, exported in her script before it launches `claude`:

```bash
export CLAUDE_CODE_WEB_SEARCH_REFILLS_PER_HOUR=50
```

The variable takes plain digits only. Another spelling, such as `50/h`, reads as unset, which leaves refill off in her non-interactive run.